**`get_stock_price`: a well-described Claude API tool**

`get_stock_price` illustrates a good tool description. It states the function, the valid input, the return value, the time to use it, and what is excluded.

```json
{
  "name": "get_stock_price",
  "description": "Retrieves the current stock price for a given ticker symbol. The ticker symbol must be a valid symbol for a publicly traded company on a major US stock exchange like NYSE or NASDAQ. The tool will return the latest trade price in USD. It should be used when the user asks about the current or most recent price of a specific stock. It will not provide any other information about the stock or company.",
  "input_schema": {
    "type": "object",
    "properties": {
      "ticker": {
        "type": "string",
        "description": "The stock ticker symbol, e.g. AAPL for Apple Inc."
      }
    },
    "required": ["ticker"]
  }
}
```

The `ticker` parameter gets a description of its own, complete with a sample value.